A staff accountant scrolling through a new client's transactions sees long lists of outside addresses with no names attached, and one wallet that moves funds constantly. He asks whether the setup process deals with either problem.

The last three steps of the roadmap in the `tres-onboarding` skill, part of the TRES Finance plugin for Claude Code, cover both. Step 6, Export Unidentified Addresses, extracts 3rd-party addresses from transactions. Step 7, Import Contacts, labels the identified addresses and imports them back into TRES. Step 8, Rollup Rules, sets up transaction aggregation for high-volume wallets, which suits his busy wallet.

Step 6 uses `tres-export-3rd-party-contacts`, which produces an XLSX workbook. He will need to fill in who each address belongs to offline, and the skill has Claude offer to pause there until he is ready.